# How to compact a long conversation in the Go SDK tool runner

Compaction replaces earlier messages with a summary. Under the `compact-2026-09-04` beta, you pick the moment: a request carrying the `Compaction` param gets back one `compaction` block, and that block takes the place of the messages it summarizes. The tool runner in the Anthropic Go SDK, which loops between Claude and your tools, handles this through `CompactBeforeNextTurn()`.

**Step 1: enable the beta.** The runner will not add it, so list it in `Betas`.

```go
runner := client.Beta.Messages.NewToolRunner(tools, anthropic.BetaToolRunnerParams{
	BetaMessageNewParams: anthropic.BetaMessageNewParams{
		Model:     anthropic.ModelClaudeSonnet5_6,
		MaxTokens: 1024,
		Betas:     []anthropic.AnthropicBeta{anthropic.AnthropicBetaCompact2026_09_04},
		Messages: []anthropic.BetaMessageParam{
			anthropic.NewBetaUserMessage(anthropic.NewBetaTextBlock("Find every page that mentions rate limits.")),
		},
	},
})
```

**Step 2: trigger on a threshold.** Check input tokens on each message:

```go
for message, err := range runner.All(ctx) {
	if err != nil {
		log.Fatal(err)
	}
	if message.Usage.InputTokens > 100_000 {
		runner.CompactBeforeNextTurn(anthropic.BetaCompactionConfigUnionParam{})
	}
}
```

A call made while handling the compaction response has no effect, so this check cannot compact twice in a row.

**Step 3: expect a delay.** The call schedules the work and does not perform it. The current turn finishes first, tool calls included, and a turn paused with `pause_turn` is resumed and completed. Then the runner asks for a summary, swaps its history for the compaction response and continues. A second call before that point overwrites the pending one.

**Step 4 (optional): steer the summary.** The argument is the same config as the `Compaction` field of `BetaMessageNewParams`. Its zero value stands for `{"type": "summarize"}`. To supply instructions:

```go
runner.CompactBeforeNextTurn(anthropic.BetaCompactionConfigUnionParam{
	OfSummarize: &anthropic.BetaSummarizeCompactionParam{
		Instructions: anthropic.String("Keep the page URLs found so far."),
	},
})
```